Nothing has to be written to disk when a Python program only wants to process a file that a skill or the code execution tool created in the Claude Files API. Download it and hold the content in a variable. For raw bytes the call is `read()`, and for text it is `text()`. Write each as a method call, with `()` on the end.

```python
file_content = client.files.download("file_011CNha8iCJcU1wXNR6q4V8w")
data = file_content.read()
```

User-uploaded files cannot be downloaded. Use SDK 0.124.0 or later with no beta header, and note that Amazon Bedrock and Google Vertex AI lack the Files API.